**Sliding window versus server-side clearing**

*Isn't a rolling "last N messages" window equivalent to context editing, just done on my side? Claude API, prompt caching on.*

For the cache, they differ a lot. Client-side trimming on every turn alters history every turn, so it restarts the prompt cache every turn.

Context editing (which clears older content on the server) and server-side compaction (which summarizes it) restart the cache only when they actually clear or summarize. Turns between those events can keep reading the cache.

Where history has to shrink, prefer the server-side options. With context editing, each clear restarts the cache at that point, so clear enough at once to make the restart worth it. Check recall on your eval as well, since the model now reads less of the conversation.